An AI-powered spreadsheet tool that works across Excel, Google Sheets, and a standalone web and desktop app was the first commercial product of a research lab whose focus is building more human-like AI. The tool is called Shortcut, and the lab behind it is Fundamental Research Labs, which was two years old when Anthropic profiled it in a customer case study.